**New to Claude Code here. People mention "personal", "project" and "organization" skills and hooks. What do those words mean, and which one wins if I have duplicates?**

The three words describe who a feature reaches or where it comes from. Personal features apply only to you. Project features are shared with your team through the repository. Organization features come from your administrators.

No single level always wins. If the same feature exists in two places, such as a personal `deploy` skill and a project `deploy` skill, what Claude Code uses depends on the type of feature. CLAUDE.md files and hooks all apply together, although settings can disable some hooks. For skills, subagents, and MCP servers with the same name, only one applies.